A document-analysis vendor reaches Claude through a cloud platform. The product team wants to add zero data retention (ZDR) as an option for the businesses that use its service, and a developer is about to start building it.

The first action is a question for the account team. An organization that uses Claude through a cloud platform and plans to offer ZDR to its end customers should first ask its account team whether it can. End customers are the customers who use Claude through the vendor's product.

Offering ZDR is connected to user profiles, the feature that lets Anthropic tell each end customer's traffic apart. For promptable offerings on certain models, user profile setup includes accepting terms that cover end customers' traffic, then checking eligibility and splitting traffic into workspaces. Anthropic's guide "Use user profiles on a cloud platform" is the starting point for cloud platform users.